Running setup code in Python at the start of a Claude Agent SDK session needs a workaround. `SessionStart` exists as a callback hook in the TypeScript SDK, while Python offers it only as a shell command hook in a settings file such as `.claude/settings.json`. To keep the initialization inside your Python program instead of a shell command, send the query with a `ClaudeSDKClient` and fire the logic when the first message arrives from `client.receive_response()`.